**I'm moving from Claude Opus 5.5 to 5.6. Is there one changelog for everything, or do I diff the behavior myself?**

You don't have to work it out yourself. Anthropic publishes two separate pages for this move. "What's new in Claude Opus 5.6" describes the changes from Claude Opus 5.5, so 5.5 is its baseline: https://platform.claude.com/docs/en/models/opus-5-6/whats-new-opus-5-6

The "Claude Opus 5.6 migration guide" covers what to change in your code: https://platform.claude.com/docs/en/models/opus-5-6/migration-guide

Read the first to learn how the model differs, and the second when you edit your integration. As for prompts, keep the ones you run on Claude Opus 5.5 and change them only where you see a behavior that the "Prompting Claude Opus 5.6" guide describes.